# Questions and answers: session overrides for auto-compact in Claude Code

*What is auto-compact, and is it on by default?*
Auto-compact is Claude Code's automatic compaction of a conversation as context nears the auto-compact window, the threshold that triggers it. The `autoCompactEnabled` setting governs it. This Boolean is `true` by default, any settings file can contain it, and `{"autoCompactEnabled": false}` stops automatic compaction.

*I toggled **Auto-compact** in `/config`. Where was that saved?*
That toggle writes the `autoCompactEnabled` key to your user settings.

*Can I disable it for a single session without editing a file?*
Yes. The `DISABLE_AUTO_COMPACT` environment variable switches auto-compact off for one session.

*My settings say `true`, yet nothing compacts automatically. Why?*
Check whether `DISABLE_AUTO_COMPACT` is turning it off. Once either the variable or the setting has turned auto-compact off, the other one can't bring it back. For the same reason, the variable can't restore compaction that `autoCompactEnabled` disabled.

*What still works when auto-compact is off?*
Running `/compact` manually works as before. Idle compaction stops, because it is switched off together with auto-compact.

*I want compaction at a different size for one session rather than none at all. What do I use?*
Pass a size to the `--autocompact` flag. For that session it overrides `autoCompactWindow`, the setting that holds the window as a number of tokens.

*What if `CLAUDE_CODE_AUTO_COMPACT_WINDOW` is also set?*
That environment variable ranks above both the `--autocompact` flag and the `autoCompactWindow` setting. The exception is when Claude Code ignores the value the variable holds.